Viewport and layout rules for MCP Apps (interactive interfaces inside Claude's conversation) on mobile cover four points. The design should work at variable widths, starting at a 320pt minimum and reaching up to tablet size. It should respect safe areas on notched devices. Layouts should be full-width, with no side margins that waste screen space. Content should reflow gracefully, which means avoiding fixed-width layouts.